**What `validate_archive` demands of the request**

`validate_archive`, a marketplace check in the Claude Enterprise Plugins API, answers `400` unless the body is `multipart/form-data` holding one `archive` file part, with a file name, and no other form field. Python SDK call:

```python
client = anthropic.Anthropic()

with open("marketplace.zip", "rb") as archive:
    report = client.organization.plugin_marketplaces.validate_archive(archive=archive)
```

It answers `413` if the `archive` part or the request's declared body length passes 32 MB. The remedy is a smaller archive, or validating the repository by URL.